**Q: My repo adopted the Claude Code Migration Kit, but none of the `migration/` files exist. I believe Claude starts with a feasibility check in that case. True? And where do reports and logs land later?**

True. The CLAUDE.md of Anthropic's Claude Code Migration Kit says that if the artifact paths don't exist yet, the migration hasn't started, so Claude should run `prompts/00-feasibility.md` first and stop at its verdict. Later, the Step 2 stress-test report goes in `migration/stress-test/`. Every prompt writes one line per gate (a human sign-off point) to the cost log, `migration/cost-log.tsv`. The deviation log has no file of its own: it is the Deviation log section of `migration/RULEBOOK.md`, written at gates.